An engineering director planning her department's next few years asks whether an AI coding agent will always need someone to break work into tickets for it, or whether its makers intend something bigger.

Walden Yan, co-founder and CPO of Cognition, described the company's long-range aim for Devin, its AI software engineer, in a Q&A with Anthropic. His "far-out vision" is Devin going beyond an IC engineer, meaning an individual contributor who works on tasks. People would give Devin much higher-level goals. Devin would then come up with its own tasks and spin up its own engineering team to carry them out.

Yan offered this when asked what he was most excited about looking ahead, so the director should treat it as Cognition's distant goal rather than a description of what Devin did at the time.